The baseline cost per task for a Claude API project is whatever honest number is cheapest to obtain. The `/claude-api cost-optimize` workflow tries history first, which is free: usage and cost reports or the application's logged `usage` objects. Next comes a paid baseline run, which needs the user's approval. If the user declines that spend, the baseline is estimated from the code and any bill figure readable in the Console, labeled as an estimate, and the audit continues.